**Preserved thinking and the size of tool results**

Preserved thinking ties Claude's reasoning to the content that came before it, so on models with this behavior the time to reduce a tool result or image is before it is first sent. Shorten long output and downscale images at that stage. After the content has gone out, application code that clears it, shortens it, or re-encodes it makes the thinking that follows invalid. The request then fails the prefix check and can get a 400 error from the Claude API.